**The human-transfer prompt edit rejected by `hillclimb`**

Step 4 of Anthropic's first tau2-bench retail search with the Claude API skill's `hillclimb` command was a prompt edit telling the agent, by then Claude Sonnet 5 at `low` effort, to transfer to a human only when asked. It fixed the 3 cases it was aimed at and broke 10 others with a generic "say what you can and can't do" template. The score was 71.9%, and the edit was rejected and reverted.